Members with Android phones might have their chat search terms logged outside the organization's key, even when the Claude Enterprise organization has a customer-managed encryption key (CMEK) in effect. The cause is an old app version that puts those terms in the request URL. Check the installed version number: anything below 1.261123 sends the terms this way. The minimum version that keeps chat search terms out of the URL is Claude for Android 1.261123, and later versions qualify too.